**Analyze, apply, run, record**

"Analyze, apply, run, record" is the sequence of every round when hill-climbing a Claude-powered app on an eval: choose a change, make it, run the eval and log the outcome. Two non-negotiable rules govern all rounds. First, the only transcripts ever read come from the train split, the cases set aside for studying failures. Second, the eval set and the budget stay as agreed unless the user approves a change.